# Annotated policy: maintaining CMEK registrations

An organization on Claude Platform on AWS can register a customer-managed encryption key (CMEK), meaning an AWS KMS key that it controls. The platform keeps a record of which KMS key ARNs are registered, and the IAM statement below covers all five actions on that record.

```json
{
  "Effect": "Allow",
  "Action": [
    "aws-external-anthropic:RegisterKey",
    "aws-external-anthropic:ListKeys",
    "aws-external-anthropic:GetKey",
    "aws-external-anthropic:UpdateKey",
    "aws-external-anthropic:DisableKey"
  ],
  "Resource": "*"
}
```

**The first two actions** work on the collection, `/v1/organizations/external_keys`. `RegisterKey` authorizes `POST`, and `ListKeys` authorizes `GET`.

**The other three** work on `/v1/organizations/external_keys/{id}`: `GetKey` for `GET`, `UpdateKey` for `POST`, and `DisableKey` for `DELETE`. The caller fills `{id}` with the KMS key ARN after URL-encoding it.

**The `Resource` line** is `"*"` because external key actions are account-scoped. Writing a workspace ARN there would have no effect.

**What the names might suggest but do not mean.** None of the five actions creates, modifies, or disables a key inside AWS KMS. `DisableKey` removes the registration only, and the request is rejected while any workspace still uses the key.

**What the statement leaves out.** It does not let the holder attach a registered key to a workspace, because attachment counts as a workspace operation. The principal doing the attaching needs `CreateWorkspace` or `UpdateWorkspace`, and it also needs three KMS permissions on that key: `kms:DescribeKey`, `kms:Encrypt`, and `kms:Decrypt`.